A vault, in Claude Managed Agents (beta), is the object that stores credentials for MCP (Model Context Protocol) servers, such as an OAuth credential for Slack's MCP server or the GitHub MCP credential. The agent names the MCP server and its URL with no auth attached. Each session then receives the credentials by listing vault IDs when it is created. In the Anthropic PHP SDK:

```php
$session = $client->beta->sessions->create(
    agent: $agent->id,
    environmentID: $environment->id,
    asyncTools: ['type' => 'enabled'],
    vaultIDs: [$vault->id],
);
```